Condensing the early part of a chat history normally requires a summarization routine in the application. The Claude API can take over that job: Claude itself writes a summary on the server, and the summary takes the place of the earlier turns. A developer who uses this writes no summarizer. The beta feature that does it is called compaction.